**Per-request usage and per-session usage in Claude Managed Agents: a comparison**

The beta Claude Managed Agents session Events API has two types that report usage, and they differ in scope.

| | `BetaManagedAgentsSpanModelUsage` | `BetaManagedAgentsSessionUsageSnapshot` |
|---|---|---|
| Scope | A single model request | A session |
| Description | Token usage for that request | Point-in-time snapshot of cumulative usage |

A developer who wants the token usage of one model request needs `BetaManagedAgentsSpanModelUsage`. A developer who wants running totals for the session needs the snapshot.

The snapshot covers more than tokens. Four of its fields concern tokens: `input_tokens`, `output_tokens`, `cache_read_input_tokens` and `cache_creation`. The first two are totals across all turns. The third is the total number of tokens read from prompt cache. The fourth, of type `BetaManagedAgentsCacheCreationUsage`, gives the tokens used to create prompt cache entries with a breakdown by cache TTL (time to live). The other three fields are `active_seconds`, `list_cost` and `server_tool_use`. Every one of the seven is marked optional, so client code should allow for any of them being absent.

Time is measured at session level by `active_seconds`, a number in double format. It accumulates the seconds in which the session had at least one thread in running status. When threads run concurrently, their overlapping activity is counted once. The session's runtime cost is priced on this duration.

Refusals are described by neither usage type. Structured information about a refusal has a separate object, `BetaManagedAgentsSessionRefusalStopDetails`.